Someone who wants hands-on practice building an assistant for a busy executive, one that keeps track of the calendar, writes meeting briefings and produces draft communications, can find an exercise for exactly that in the anthropics/agent-sdk-workshop repository. It is one of the workshop's breakouts, it is called the Chief of Staff Agent, and its files sit under `02-breakouts/chief-of-staff`.